Knowing where tokens go is the starting point of a cost audit for an application built on the Claude API. Three routes lead to that profile. With a Claude Admin API key, the organization's usage and cost reports supply it. If the application logs the `usage` object from each API response, those logs serve. When neither exists, spend is estimated from the code that builds requests. Anthropic's command that performs this holistic audit in Claude Code is:

```
/claude-api cost-optimize
```